**Decision guide for developers: which tool to use once a Claude Design project is in Claude**

Standalone Claude Design (claude.ai/design) closes on December 14, 2026, and moved projects become artifacts in Claude.

**To create a new design from the terminal,** use `/design` in Claude Code. The close doesn't affect it.

**To publish a design system to Claude,** use `/design-sync` with Claude Code 2.1.329 or later on your own computer. After the close, `/design-sync`, a `/design-login` sign-in, and the standalone MCP server can't read or change standalone projects.

**To attach a local folder,** use Claude for Mac, Claude for Windows, or Claude Code. The web can't attach one.

**To get every file,** choose "Entire project (.zip)" in the Export menu. An HTML export contains only the open page. For all pages in one file, pick "All pages (.pdf)" or "All pages (.png)" and keep the tab on screen until it finishes.

**To apply project rules,** state them in the chat or ask Claude to read CLAUDE.md. The file moves, but Claude doesn't follow it automatically. Name the page you want changed, because editing a shared style or script file changes every page that shares it.

**To hand-edit a React or plain HTML page,** convert it, since the Properties and Code panels can't edit it. Editors click "Convert to Artboards" (or "Convert to Slides" or "Convert to Doc"), ideally on a computer in Chrome, Edge, or Claude Desktop. Without a button, ask Claude to rebuild the page as a new design. The result is a new artifact, the original page stays, and the work counts toward usage limits. Test one page first, as sorting and similar behavior may not survive.

**To reuse a template,** duplicate it. Moved templates arrive as ordinary projects.